Marta manages laptops for a logistics firm and pushed a Claude Desktop profile listing approved SSH servers and ready-made connections. One engineer signed in with a company account, and his remote setup stopped matching the profile.

His laptop moved to the Enterprise Admin Console's configuration. A device with a Claude Desktop managed profile or registry policy makes that move when its user signs in to an organization that uses the console and chooses that organization.

After the move, these keys from the profile or its bootstrap server stop applying, even where the console leaves them unset: `sshHostAllowlist`, `sshConfigs`, `disableDesktopLocalSessions`, `sshTransport`, `sshClientPath`, and `sshHostSandboxUnavailable`.

If Marta allows the move, she sets the SSH settings that she relies on in the console too. Setting `forceLoginOrgUUID` to her Claude organization's ID in a machine-scoped profile keeps users from moving devices to another organization's console by signing in.